# Following One Zoom Scribe Batch Job from Submission Onward

Zoom AI Services Scribe, the transcription API described in the scribe skill of the partner-built Zoom plugin for Claude, handles batch jobs through five endpoints. This walkthrough takes one job through them in a typical order.

**First, the submission.** The client calls `POST /aiservices/scribe/jobs`, operation `submitBatchAsr`. The body must contain `input`, `output` and `config`. It may also carry `reference_id`, `notifications.webhook_url` and `notifications.secret`. Scribe answers with `job_id`, `state` and `submitted_at`.

**Next, a status check.** Operation `getBatchJobStatus` is `GET /aiservices/scribe/jobs/{jobId}`, where `jobId` is a path parameter. Its response repeats the three keys of the submission response, `job_id`, `state` and `submitted_at`, and adds a fourth, `summary`.

**Along the way, a look across jobs.** To see this job among others, the client calls `GET /aiservices/scribe/jobs`, operation `listBatchJobs`. Three query parameters are accepted: `state`, `page_size` and `next_page_token`. The response holds `jobs` and `next_page_token`.

**Then, the files.** Operation `listBatchJobFiles` is `GET /aiservices/scribe/jobs/{jobId}/files`. Besides the `jobId` path parameter, it accepts `page_size` and `next_page_token` in the query, and it returns `files` and `next_page_token`.

**If the job is no longer wanted, a cancellation.** Operation `cancelBatchJob` uses the same path as the status check with a different method: `DELETE /aiservices/scribe/jobs/{jobId}`.

The five calls, in the order used above:

```http
POST /aiservices/scribe/jobs
GET /aiservices/scribe/jobs/{jobId}
GET /aiservices/scribe/jobs
GET /aiservices/scribe/jobs/{jobId}/files
DELETE /aiservices/scribe/jobs/{jobId}
```